`types.py` is the module of the `merchant_agent` package (in the GitHub repository anthropics/commerce-agents) that defines the types used by the merchant agent, a Claude-based agent for back-office staff. It covers listings, snapshots and series, `DataLimitation`, alerts, issues, pricing context, campaigns, drafts, `StagedChange`, `MerchantSessionContext` and `MerchantSessionState`. Snapshots and series follow one rule for missing data: a figure that the store cannot supply is `None`, accompanied by a `note`.